**Review comments on a draft shortlist of Claude Compliance API integrations**

A colleague drafted one-line summaries of vendors that monitor Claude through the Claude Compliance API, for use by a Claude Enterprise organization. Each draft line is quoted, followed by the reviewer's correction.

> "SailPoint and Saviynt: identical."

They overlap, since both aggregate users, groups, and roles. Describe them separately. SailPoint streamlines identity and access management. Saviynt streamlines identity governance for Claude Enterprise with centralized visibility, automated access certifications, and lifecycle management.

> "Snyk: lists users."

Replace this. Snyk gives security and compliance teams a complete inventory of the Claude Enterprise environment, including models, approved MCP (Model Context Protocol) servers, and tool-level permissions. The inventory appears in the platform those teams already use to govern the rest of the stack.

> "Safeguard: archives chats."

That description fits Shield. Safeguard belongs to AI-native software supply chain security: it monitors Claude usage and surfaces vulnerabilities and risks, with AI-driven remediation across the lifecycle.

> "Shield: general alerting."

Be more exact. Shield captures Claude Enterprise chats, files, projects, and artifacts into compliant long-term storage, where behavioral analytics and NLP-based (natural language processing) risk detection surveil them. It serves regulated financial institutions as an examination-ready recordkeeping and eDiscovery layer.

> "Sola Security: activity logs only."

Too narrow. Sola Security pulls Claude Enterprise activity, user access, and conversation data into its AI-powered security platform. Add that teams can query their Claude environment in plain language, correlate it with identity tools, and surface governance risks such as overprivileged users and orphaned accounts.